The RFC 7523 `jwt-bearer` grant is the format that Claude Platform accepts at `POST /v1/oauth/token` for Workload Identity Federation (WIF), the feature that swaps an identity provider's JWT for an Anthropic token. The body is JSON, and four fields are mandatory in every request: `grant_type`, `assertion`, `federation_rule_id` and `organization_id`.

```json
{
  "grant_type": "urn:ietf:params:oauth:grant-type:jwt-bearer",
  "assertion": "eyJhbGciOiJSUzI1NiIs...",
  "federation_rule_id": "fdrl_...",
  "organization_id": "<organization UUID>"
}
```

The `grant_type` value never varies, and `assertion` carries the OIDC JWT. A rule enabled for all workspaces or for several also needs `workspace_id`.